The Claude Agent SDK from Anthropic emits OpenTelemetry traces and audit events into Google Cloud Observability, according to the description of the webinar "Claude on Google Cloud: Monitoring and Securing Agents at Scale." The same description says that the SDK's hooks and permission layers let developers enforce policy on every tool call. Both capabilities are listed as things that viewers of the Anthropic and Google Cloud session will learn about.